**What exactly is the failure that Claude for Manufacturing's "absent is not zero" guidance is worried about? I'd have thought missing data would just throw an error.**

Often it does not. The guidance, shared across Anthropic's Claude for Manufacturing plugin, describes a failure that always has the same shape. A file did not land, a row did not match, a field came back empty, or an export stopped running three weeks ago. The skill then reads that hole as a fact about the plant when it is really a fact about the data. What comes out is an answer that is clean, confident and wrong in the direction that hides the problem. The guidance calls this the worst direction, because nothing in the output looks like it needs checking.